A recipe-planning service runs Claude Managed Agents (beta) on one self-hosted virtual machine. Two customers of the same restaurant chain open sessions at once, and the developer wants both sessions to use the chain's shared memory store, the lasting collection of memory files attached to a session at creation. Both workers currently see the same disk.

That layout cannot work. Each session needs the store mounted at the same path under `/mnt/memory/`, so two sessions cannot mount one store on one filesystem simultaneously.

The fix is a separate filesystem for every session that shares the store. Running one sandbox per session provides that automatically, with no extra memory setup for isolation. The developer does not need a second machine either, because a single host can run many of these per-session sandboxes side by side.